A valid macOS managed preferences profile can still leave Claude Code with a timeout while it reads an organization's managed settings, with text such as `plutil timed out after 5 seconds`. Retrying is the first step for timeouts, and a recurring one goes to your administrator. You can recognize the timeout case by the phrase `Reading them timed out` or `The read did not finish` in the message, which belongs to the `Unable to read managed policy settings.` error.